**Changing how VS Code launches Claude Code**

When you need to adjust the way Claude Code is launched from its VS Code extension, look to four options. Passing environment variables is handled by `claudeCode.environmentVariables`, Python environment activation by `claudeCode.usePythonEnvironment`, suppression of login prompts by `claudeCode.disableLoginPrompt`, and the choice of launching executable by `claudeCode.claudeProcessWrapper`. Together these four are known as the extension's startup settings.